**Half my team started their courses on the old course site and brought them over later. For those people, is `created_at` on the Claude Academy enrollment the day it was brought over?**

It's the original date. In an enrollment returned by the Admin API, `created_at` records when the member first enrolled in the course. Skilljar is the former course site, and an enrollment that came from Skilljar carries the date from there. The value for your teammates therefore reflects their Skilljar date and not the day the course arrived in Claude Academy. Like every time on the enrollment, it is in UTC, for example `2026-10-03T16:20:00Z`.